**What does `mcpScheduledTaskApprovalLifetimeDays` = 0 do? Unlimited?**

It means the opposite of unlimited. In Claude Desktop on 3P 19.56994.0 or later, a value of `0` makes no approval count for scheduled tasks, so a run that nobody attends exchanges no files with your managed MCP servers, the connectors your organization deploys to devices. Files that arrive inside a tool's result, such as a Gmail attachment, fall outside this rule. From Claude Desktop 20.10192.0, a user who is at the computer during a run can still allow files for that run. To let approvals last for unattended runs of one scheduled task, set the key to `1` or more, which is the number of days the approval lasts.